**Would dropping from Claude Fable 5.2 to Claude Opus 5.6 make my app snappier?**

The published latency ratings don't suggest so, because Claude Fable 5.2 and Claude Opus 5.6 are both rated Moderate. One step quicker is Claude Sonnet 5.6, rated Fast, and Claude Haiku 5.5 holds the Fastest rating.

These labels are comparative: they rank models relative to the current Claude lineup and are not response times. The latency you observe depends on three things besides the model: how long the prompt is, how long the output is, and the thinking effort. If responsiveness is the goal, look at those alongside a move to Claude Sonnet 5.6 or Claude Haiku 5.5.